**Open diff in the Claude Code VS Code extension**

Open diff, in the new look of Claude Code's VS Code extension, was improved in version 2.1.336 (December 3, 2026) to show a finished edit in the diff editor together with the whole file. The same release improved chats opened from the session list: their edits opened in a diff tab again, provided there was room beside the chat.